**Which plans get Claude Code voice calls? Desktop app only?**

Four plans have them: Pro, Max, Ultra, and Team, and on all four the feature is in public beta. A voice call lets you speak your requests while Claude answers out loud and passes them along to the coding session.

The desktop app isn't the only place to start one. In the Code tab of Claude Desktop, you begin a call with the **Talk to Claude** button if it shows in the prompt box. When that same button appears in a cloud session at claude.ai/code, clicking it starts a call there as well.